A volunteer administrator at a food bank network wants a record of Cowork activity from staff laptops, some of which haven't been updated in a long while. Before building anything, she needs to know whether her organization qualifies. Cowork monitoring, which exports usage events through OpenTelemetry (OTel) to the organization's own collector, has two prerequisites.

The first is the plan: monitoring is available for Team and Enterprise plans, and her organization's Team plan meets that. The second concerns sessions that run on a user's computer, where OTel monitoring requires Claude desktop app version 1.1.4173 or later. She checks the app version on each laptop, updates any that are older than 1.1.4173, and then configures the collector in **Organization settings > Data and privacy** under **Monitoring**.